Hashing a 43- to 128-character `code_verifier` with SHA-256 and encoding the result as unpadded base64url gives `BASE64URL(SHA256(code_verifier))`. The Claude Platform OAuth beta expects that value as `code_challenge` in a pushed authorization request (PAR), with `S256` as the `code_challenge_method`. A separate limit of 2,048 characters covers two other parameters in the same request. One is the random value used once and checked on the callback, `state`; the other is the callback address that must exactly match a registered URI, `redirect_uri`.